**What does a "guarded" setup look like for Claude Managed Agents in Python? I'm new and keep hearing the term.**

It means `agents.create()` runs only when no agent exists yet, either in a setup script or behind an `if agent_id is None:` check. You persist the returned ID in a config file, environment variable or secrets manager. Each run then loads it and calls `sessions.create()`.

```python
agent_id = load_agent_id()  # your own helper

if agent_id is None:
    agent = client.beta.agents.create(...)  # model, system, tools
    agent_id = agent.id
    save_agent(agent.id, agent.version)  # your own helper

session = client.beta.sessions.create(agent=agent_id, ...)
```

The `...` marks arguments left out of this sketch. The persisting step is essential: without a saved ID, the guard passes every time and orphaned agents accumulate. Managed Agents is in beta, and the SDK sets its beta header automatically.